# Choosing a tool definition property in the Claude API

Tools in a Claude API request's `tools` array, user-defined ones included, take up to six optional properties: `cache_control`, `strict`, `defer_loading`, `allowed_callers`, `input_examples` and `eager_input_streaming`. They cover how a tool loads, who may invoke it and how its inputs are validated, and each one has its own list of supported tools. This guide starts from four needs.

**"This tool shouldn't be in the initial system prompt."** Use `defer_loading: true`. The definition loads on demand, when tool search returns a `tool_reference` pointing to it. Every tool but the wait tool supports deferral. For the computer use and browser use toolsets, the setting goes on each member within `configs`.

**"Tools must load mid-conversation without breaking the prompt cache."** `defer_loading: true` meets this need as well. When tool search loads a deferred tool, an existing cache entry isn't invalidated. Keep `cache_control` breakpoints on tools that aren't deferred.

**"Code in the execution sandbox should be able to call this tool."** Use `allowed_callers`, the property that restricts a tool's callers for programmatic tool calling. Check the tool type first. Neither `mcp_toolset` nor the wait tool supports the property, and `computer_toolset_20260801` and `browser_toolset_20260801` permit only `["direct"]`, which rules out sandbox callers.

**"The application wants fine-grained streaming of this tool's input."** Set `eager_input_streaming` to `true`. A value of `false` keeps standard buffered streaming. The choice exists only for user-defined tools, so Anthropic-provided tools such as bash, the text editor and web search can't use it.